**@mcp.prompt in Python**

The `@mcp.prompt` decorator defines a prompt, meaning a pre-built instruction template for clients, in a Python Model Context Protocol (MCP) server. It follows a pattern similar to the decorators used for tools and resources. The decorator is placed above a function and is passed a `name` and a `description`:

```python
@mcp.prompt(
    name="format",
    description="Rewrites the contents of the document in Markdown format."
)
```